To avoid making users wait, the team behind a coding assistant built on Claude Sonnet 5.5 summarizes long sessions in a worker process. The chat continues meanwhile, and when the summary is ready the app swaps it in for the older messages. After each swap, recent reasoning stops being accepted.

The cause is the preserved-thinking check in the Claude API. Every `thinking` block is signed against the conversation that produced it: system prompt, tools and all preceding messages. Background compaction, which is compacting off the critical path and swapping the summary in later, changes what precedes the newer turns. Every turn produced above the swap point therefore fails the check, just as verbatim turns do when a summary replaces the history before them.

No append-only client-side form of background compaction exists without the `compact-2026-09-04` beta, which provides on-demand compaction.